**How to change your commercial-legal setup after the first run**

The commercial-legal plugin in Anthropic's claude-for-legal repository stores a team's contract positions and rules in a practice profile, which its cold-start-interview skill writes. Several commands revise that profile later, and each one touches a different amount of it.

**Move up from a quick start.** The quick start path covers only Part 0 (role, practice setting, integrations) and the playbook side, leaving `[DEFAULT]` markers on everything else. To take the whole interview, or to redo a single part, run one of these:

```
/commercial-legal:cold-start-interview --full
/commercial-legal:cold-start-interview --redo <section>
```

**Rebuild one side of the playbook.** The playbook is kept separately for sales and for purchasing. Either command below re-runs Part 2 alone, calibrated to the side you name:

```
/commercial-legal:cold-start-interview --side sales
/commercial-legal:cold-start-interview --side purchasing
```

Your answers go into `### Sales-side playbook` or `### Purchasing-side playbook`. Part 0, Part 1 (team, volume, mix) and Part 3 (escalation matrix) are not asked again, since none of them depends on the side. The skill instructs Claude to leave the other side alone if it is already populated. With neither side populated, the flag builds the one you requested, and the other remains a placeholder pointer until you run `--side <other>`. Afterward, the `**Active side:**` marker in `## Playbook` is set to `sales` or `purchasing` when only one side was built, and to `both` when both are populated.

**Start the interview over.** You can also ask in plain words, such as "let's redo the interview" or "my playbook changed." On an explicit request like that, the skill tells Claude to run setup again and show you a diff before it overwrites the profile.